On charts, the deck-refresh skill in Anthropic's pitch-agent plugin gives Claude a specific instruction: update the underlying series values so that the bars or lines actually move. Series values are the data that drive the chart, as distinct from the labels printed on it. The skill explains the reason in one sentence: "Editing just the label without the data leaves a chart that lies." The instruction belongs to Phase 4, where approved changes are carried out.